**Claude Quickstarts: What the Collection Is**

Claude Quickstarts, kept in the GitHub repository anthropics/claude-quickstarts, is a collection of projects meant to help developers begin building applications with the Claude API quickly. Each project in it, called a quickstart, is offered as a foundation that a developer builds upon and customizes for a specific need.

A Claude API key is required to use the quickstarts. A developer who does not have one yet can sign up for free at console.anthropic.com.

Three of the projects show how wide the range of the collection is.

The Customer Support Agent is a support system assisted by AI. It demonstrates how Claude's natural language understanding and generation can be put to work answering customers, and it has access to a knowledge base.

The Browser Use Demo moves from conversation to action on the web. The repository's README calls it a complete reference implementation for browser automation. Through a custom browser tool backed by Playwright, Claude can navigate websites, inspect and interact with DOM elements (the parts that make up a page's structure), extract content and fill forms.

The Autonomous Coding Agent takes on work that spans several sessions. Powered by the Claude Agent SDK, it follows a two-agent pattern in which an initializer is paired with a coding agent, and it can build complete applications over multiple sessions. Progress is persisted through git and through a feature list, which the agent works through incrementally.